**Q: Sign in with Claude keeps throwing errors. Who do I contact, the app or Anthropic?**

That depends on the message this beta feature shows:

- "Can't sign in to (app)": the app limits who can sign in. Switch accounts or contact its team.
- "(App) is in testing": only test users get in. Contact the app's team.
- "This link has expired or was already used": restart from the app.
- "Invalid OAuth request": restart from the app, and contact its team if it recurs.
- "Authorization failed" or "Couldn't verify your browser": restart from the app once, then contact Claude support if it continues.

In general, Claude support covers the Claude login and approval page. The app's team covers your account, data, and bill with the app.